"Show me anything that happened since my last check" is what a developer at a ticket resale app wants from Anthropic's cases about the app's help bot. He has two timestamps to filter on and isn't sure which answers that question.

The right one is `updated_at`. The Safety Cases API, in beta and part of the Compliance API, lists Safety Cases, which Anthropic sends with 7 calendar days to respond. Sending a time as `updated_at[gte]` returns the Safety Cases that opened, closed or got a Safety Notice (a message from Anthropic) since then, so one filter covers all three events.

A filter on `created_at` answers a narrower question. If a Safety Case was read on Monday and closes or gets a Safety Notice on Thursday, that filter misses the change. It can even miss a new Safety Case. In the Python SDK, the keyword for the recommended filter is `updated_at_gte`.